Marta runs the documentation site for a small database company. Her access logs show a stream of automated page reads, and she wants to know which ones come from developers whose coding assistant is reading her docs. She also keeps a Markdown copy of every page and wonders whether those readers could get it in place of the heavy HTML.

Claude Code's WebFetch tool, which Claude uses to read web pages, covers both needs through the headers it sends. Each request carries a `User-Agent` header that begins with `Claude-User`, so Marta can filter her logs on that prefix. WebFetch also sends an `Accept` header that prefers Markdown over HTML. If her server supports content negotiation, meaning it picks a response format based on what the client asks for, it can hand back the Markdown version directly.